**For our funnel dashboard, can I count every `access_denied` from Sign in with Claude as "user refused consent"?**

That label would overcount refusals. A declined request in this beta flow does come back with `error=access_denied` and an `error_description` where the `code` would have been, while `iss` and `state` are still present:

```text
https://app.example.com/claude/callback?error=access_denied&error_description=the+user+declined+the+request&iss=https%3A%2F%2Fidentity.anthropic.com%2Fusers&state=RANDOM_STATE
```

However, a user who isn't able to approve the request produces `access_denied` too, so the error value doesn't tell you that anyone chose to refuse. Count these as incomplete sign-ins. Treat the user the same way: stop the flow and tell them that the sign-in didn't complete, without claiming that they declined.